How do you know that a support chatbot built on Claude can go into production? Assess its performance systematically, pairing quantitative methods with qualitative ones. Expect to revise along the way, since prompts frequently reach production quality only after being tested and tuned. The tool for that tuning is a strong empirical evaluation built around your defined success criteria.